**Oops, I removed Anthropic's plugin catalog from our Claude org. Is it gone for good?**

No, you can add it back. Go to **Marketplaces** in **Organization settings** of your Team or Enterprise organization. The clicks depend on which layout you have:

* If **Marketplaces** is a tab of the **Plugins & skills** page, select **Add**, then **Add marketplace**, then **Browse Anthropic sources**. Select **Add** next to the source you want.
* If **Marketplaces** is a separate page, begin with **Add marketplace**, then choose **Browse Anthropic sources** and select **Add** beside the source.

The only difference between the two paths is the first step: the tab layout has an **Add** menu to open first, while the page layout puts **Add marketplace** in front of you directly.